A support engineer gets a ticket: the team's deployment tool, shipped in a Claude Desktop marketplace plugin, works on one remote server over SSH but never appears on another. The plugin and the laptop are the same, so she looks at the host.

In a Claude Desktop SSH remote session, any of these can keep a plugin's MCP server from loading on the host:

- a `managed-mcp.json` file on the host
- `disableSideloadFlags`, `allowedMcpServers`, or `deniedMcpServers` in the host's Claude Code managed settings
- a setup in which the organization starts Claude Code on the host itself

She should check the failing server for each in turn. One workaround to avoid is copying a managed server into Claude Code's own configuration on the host: the session never loads a server there that has a managed server's name, and it shows no message.